A status event on the primary thread of a Claude Managed Agents session (beta) may describe a different thread. Like other child threads, those created for a dynamic workflow run have their creation event (`session.thread_created`) and status changes (`session.thread_status_*`) copied to the primary thread, and their thread webhooks fire. Message events from those threads are left out of the copying. Before treating a status event as the primary thread's own, check which thread it belongs to by its `session_thread_id`.